An analyst on a bank's advisory team has several sales running at the same time. Before the Monday meeting she needs to see where each one stands, which stages have been reached, and who still owes what. The Investment Banking plugin in Anthropic's anthropics/financial-services GitHub repository includes a command for this, `/deal-tracker`, described as "Track and review live deal pipeline."

The command tells Claude to load the plugin's `deal-tracker` skill. With that skill, Claude reviews deal status, updates milestones and manages action items across live deals, which covers the three things she wanted to check.

She loads the plugin from its folder:

```bash
claude --plugin-dir /path/to/investment-banking
```

Then she types the command by itself, since its listing shows no company or deal argument:

```
/deal-tracker
```